**Q: Where does the litigation-legal setup interview save my answers?**

In the litigation-legal plugin from anthropics/claude-for-legal, the `cold-start-interview` skill writes the completed practice profile here:

```
~/.claude/plugins/config/claude-for-legal/litigation-legal/CLAUDE.md
```

If the parent directories don't exist, the skill has Claude create them. The profile's sections follow the template at `${CLAUDE_PLUGIN_ROOT}/CLAUDE.md`, which serves as the scaffold, and the footer gets a date. Before finalizing, the skill tells Claude to check the result with you by asking: "Here's what I captured — anything wrong?" That is your chance to correct the profile before the plugin's other skills start relying on it.